# Test plan: a hand-written SSE parser for the Claude Messages API

This plan covers a parser for streamed Claude Messages API replies, which arrive as Server-Sent Events (SSE). Each case gives a property of the stream and the assertion that checks it.

**Case 1: framing.** An event is an `event:` line with a name, followed by a `data:` line of JSON. Assert that the JSON `type` equals the name, as with `event: message_stop` and `data: {"type":"message_stop"}`.

**Case 2: first event.** Assert that the stream opens with `message_start`, and that its `message` object has `"type":"message"` and an `id` shaped like `msg_...`.

**Case 3: nesting.** Message-level events surround block-level ones. For a fixture with one content block, assert this order: `message_start`, `content_block_start`, `content_block_delta`, `content_block_stop`, `message_delta`, `message_stop`.

**Case 4: block text.** Feed the parser these events:

```
event: content_block_start
data: {"type":"content_block_start","index":0,"content_block":{"type":"text","text":""}}

event: content_block_delta
data: {"type":"content_block_delta","index":0,"delta":{"type":"text_delta","text":"Hello"}}

event: content_block_stop
data: {"type":"content_block_stop","index":0}
```

All three carry an `index` field, `0` in this fixture. Assert that the text is empty after the start event and reads `Hello` after the delta, because a text block begins blank and its text comes in `text_delta` payloads.

**Case 5: output tokens.** The `message_delta` event carries the output count, as in `"usage":{"output_tokens":12}`. Assert that the parser records 12. A non-streaming reply reports `usage.input_tokens` and `usage.output_tokens` in its single JSON body, so that path gets a separate test.